During a holiday rush, a travel-booking assistant creates Claude Managed Agents sessions in bursts and some requests are rejected. The developer's raw HTTP client sleeps for a fixed ten seconds and tries again, a delay that she picked by guesswork.

The API states the wait itself. When a Managed Agents (beta) rate limit is exceeded, the response is HTTP `429` with an inner `error.type` of `rate_limit_error`, and it carries a `retry-after` header giving the number of seconds to wait before retrying.

She has two ways to replace the guess. Her own client can check for status 429, read `retry-after`, pause that many seconds and resend. Alternatively she can make the call through the Anthropic SDK, for example `client.beta.sessions.create` in Python or TypeScript. The SDK reads the `retry-after` header and retries automatically, so her hand-written sleep is no longer needed for this case.